**The connection died mid-request while CI was publishing a plugin version and then promoting it. Which of those can I just rerun?**

Rerun the promotion freely, but not the upload. In the Plugins API for Claude Enterprise, what you can repeat after a `500`, a `503`, or a lost response depends on the request.

Safe to repeat: reading, validating a marketplace, changing the served version (your promotion), and setting an installation setting or a marketplace default. An upload might already have been stored, so don't resend it blindly.

A `503` is usually a temporary failure. Retry it with backoff only if the request is safe to repeat, and stop at a retry limit that you choose yourself.